Claude Fable 5.1 and Claude Fable 5 both charge $10 per million base input tokens, yet reading cached content costs $0.25 on the first and $1 on the second. The gap comes from per-model rates. Claude Fable 5.2, Claude Mythos 5.2, Claude Fable 5.1 and Claude Mythos 5.1 charge 0.025x base input. Claude Opus 5.6, Claude Opus 5.5, Claude Sonnet 5.6 and Claude Sonnet 5.5 charge 0.05x, and every other model charges the standard 0.1x. These rates price cache hits and refreshes in Claude API prompt caching.